Roughly an hour is how long it takes for Anthropic to lose the ability to decrypt protected Claude Platform data once an organization disables its own key. That control exists when the data is encrypted under a key that lives in the organization's Azure Key Vault, AWS KMS or Google Cloud KMS rather than with Anthropic. Claude Platform calls this a customer-managed key, or CMEK, and the cutoff applies to the data that this key protects.